A warehouse training app's database has a row that holds nothing but `file_011CNha8iCJcU1wXNR6q4V8w`. The developer needs to know what that upload is and has been scanning full file listings by eye to find it.

For a single known file, the Claude Files API offers a metadata lookup. In the Python SDK, pass the ID to `retrieve_metadata`:

```python
file = client.files.retrieve_metadata(file_id)
print(file)
```

Here `client` is an `anthropic.Anthropic()` instance and `file_id` is the ID returned at upload. The call returns information about that one file. Its metadata includes `downloadable`, which is `false` for files you uploaded and `true` for files created by skills or the code execution tool. Supply the ID from your own server-side records, and never accept `file_id` values from end users.